**Q: I hand-write my HTML, CSS and JavaScript. Am I right that the Unbounce Landing Page Builder plugin for Claude can help turn that into a Classic Unbounce page?**

You are right. The plugin's `mcp-page-authoring` skill gives best practices for authoring a Classic Unbounce landing page from HTML/CSS/JS through Unbounce MCP, the set of Unbounce tools that the plugin works through. Three tools are named in the skill's description:

- `create_page_from_html`
- `create_variant_from_html`
- `update_variant_from_html`

This skill concerns Classic pages. Building or editing an Unbounce AI Builder v1 page is covered by a separate skill in the Unbounce Landing Page Builder plugin, `mcp-ai-builder-authoring`.